**Linked images still accepted minutes after an admin's change**

Ten minutes after an organization admin disables link-based media, a test call with an image URL may still go through, because the change can take up to an hour. Until an admin acts, linked images and PDFs are permitted, since on is the default. The control exists only on the Claude API, Claude Platform on AWS, and Claude Models on Google Cloud (Anthropic managed). It is found on the Claude Console's **Capabilities** page (https://platform.claude.com/settings/capabilities) under the name **Allow images and PDFs by URL**.